**Q: Can I use auto-incrementing integers as task IDs in my MCP server? They're much easier to debug.**

Sequential numbers can be enumerated, so they fail the requirement. The Model Context Protocol Tasks extension (SEP-2663, created 2026-04-27) says servers MUST generate task IDs with enough entropy that a third party cannot enumerate or guess them.

A server MAY use a task ID as a bearer token for its stored state, which means that holding the ID serves as a credential for that state. An unguessable ID doesn't replace access control, though: servers MUST also perform authentication and authorization checks on each task-related request.